A cell-tower maintenance contractor is drawing up a checklist for an agent that runs signal tests on the company's own servers, using Claude Platform on AWS. Two items read "get the key that the worker logs in with" and "attach a memory store to each run".

Neither item applies there. The setup is a `self_hosted` environment in Claude Managed Agents, in which the developer's own worker executes the agent's tools in place of Anthropic's cloud container. On Claude Platform on AWS, that worker authenticates with IAM instead of an environment key, so the first item becomes an IAM task.

The second item has to be removed from the design. Sessions, the individual runs of an agent, cannot attach memory stores there. A plan that counts on one for the signal-test runs needs rethinking before the worker is built.